**How does Claude Code decide how long a prompt cache entry lasts? Is it one value for the whole session?**

It isn't one value. Claude Code picks the time to live (TTL), meaning how long an idle gap a cached prefix survives, separately for each request, and it sorts every request into one of two fixed buckets.

The **main conversation** bucket holds your interactive turns, non-interactive `-p` runs, and Agent SDK turns, along with the helpers that Claude Code runs inline with them.

The **everything else** bucket holds requests made outside that conversation. Examples are subagents, workflows, in-process teammates, forks, compaction, and session titles.

Each bucket has its own default and its own controls, so your chat turns and a subagent's requests in the same session can use different TTLs.